**Which plans get Claude Science?**

Five plans: Pro, Max, Ultra, Team, and Enterprise. Claude Science, which adds scientific research tools to Claude, is in beta and is rolling out on those plans.

Team and Enterprise have an extra condition. Being on one of those plans is not enough by itself, because an Owner or Primary Owner needs to turn Claude Science on for the organization first. That setting is in Organization settings > Claude Science. The place to use the feature is claude.ai/science, since access is moving from the standalone Claude Science desktop app into Claude.